**Q: I've got a long streak in my Claude habit widget on iPhone. What everyday actions would wipe it?**

Several ordinary ones. A widget made with Claude for iOS (in beta on Pro, Max, and Ultra) stores your entries only on that device, and you lose them when you:

- Sign out of Claude, or your session ends, for example because it expires or you use Log out of all devices
- Delete the Claude app
- Move to a new device
- Delete the widget or its artifact

A device backup won't rescue the streak, since widget entries aren't in backups. Other triggers exist too, such as taking back the widget's access to an app or asking Claude for a change that adds more access.